`--profile <name>` in the Anthropic CLI (`ant`) names the stored profile to use for a request. From `ant` 2.17.0, the flag makes the request ignore `ANTHROPIC_API_KEY`, `ANTHROPIC_AUTH_TOKEN` and `ANTHROPIC_BASE_URL`. The request fails if the named profile doesn't exist or isn't logged in, unless a credential is passed with `--api-key-stdin` or `--auth-token-stdin`.